**Briefing for quality managers: root-cause-capa in Claude for Manufacturing**

*The problem it targets.* Between "we found a bad part" and "we fixed the reason" lies an investigation that the root-cause-capa skill characterizes as slow and expert. By its account, the delay arises because four systems hold the evidence and nobody examines them together.

*When it applies.* The skill lists the phrases that should call it up. A person might ask "why did this happen," or say "root cause," "write the 8D," "investigate this nonconformance," or "CAPA" (corrective and preventive action). It also applies when someone says "the customer wants a corrective action report." The 8D is that kind of report, organized into sections D1 to D8.

*What gets checked.* Four pattern checks are run in code. The first looks for SPC (statistical process control) drift on the relevant characteristic. The second looks for clustering by lot, shift, operator, machine and tool change. The third tests for correlation with a maintenance event, and the fourth covers recurrence. Checks that came back clean are reported separately from checks that could not run.

*What comes back.* A reviewer receives candidate causal chains ranked by the strength of their evidence. Supporting and opposing evidence is attached to each individual link. Every candidate also states what test would confirm it and what would kill it.

*Status.* The plugin's README describes Claude for Manufacturing as a reference implementation that is not actively maintained or monitored and is provided AS IS, without warranty.